Image limits for the Claude API and claude.ai, as recorded in the evaluation of the Claude Cookbook guide "Retrieval augmented generation" (July 2, 2024), differed in both file size and count. At that time the Claude API allowed 5MB per image and up to 20 images per request. The claude.ai interface allowed 10MB per image and 5 images per turn.